`strictKnownMarketplaces` is a Claude Code setting that holds an allowlist of plugin marketplace sources. Users can add and install from the sources on that list. Its scope is Managed, which means that it goes only in the managed settings an organization deploys. The user file `~/.claude/settings.json`, the project file `.claude/settings.json` and the local file `.claude/settings.local.json` are all outside its scope.